# Design note: the alternatives that MCP's SDK tiering proposal turned down

When the Model Context Protocol (MCP) proposal SEP-1730 (created 2025-10-29) defined three support tiers for MCP SDKs, it recorded five other approaches and the reason for rejecting each. The proposal is Final and preserved as a historical record; later protocol changes appear in the current specification, not in it.

**Feature matrix only.** A grid of supported features does not communicate maintenance commitment, quality standards or support expectations. The tiering system was meant to combine feature support with quality guarantees.

**Percentage-based scoring.** This was judged too granular, and a number does not capture qualitative aspects like support.

**Properties-based system.** Multiple overlapping properties could confuse users.

**Latest version listing only.** A label that names the newest supported MCP date can hide incomplete support, such as an SDK that covers that version except for OAuth. It gives no indication of maintenance commitment or issue response times, has no information on security patch timelines, and omits dependency update policies. Version numbers alone do not indicate production readiness.

**No formal system.** The ad-hoc approach in place at the time created uncertainty for users.

The accepted design contained time-based commitments, such as Tier 1 triaging issues within two business days and Tier 2 implementing new protocol features within six months. The community raised concerns about rigid timelines. SEP-1730 kept them for three reasons: users get clear expectations, maintainers get measurable goals, and progression between tiers provides flexibility.